An order quantity that must be at least 5 and come in steps of 5 can be declared on a structured outputs model in the Claude PHP SDK, but neither rule reaches the Claude API as a schema keyword:

```php
#[Constrained(minimum: 5, multipleOf: 5)]
public int $quantity;
```

The SDK takes both rules out of the JSON schema it sends, adds them to the description of `$quantity`, and tests the returned value against them. Upper bounds and string lengths get the same handling. Constraints treated this way are the SDK-validated ones: `minimum`, `maximum`, `multipleOf`, `minLength` and `maxLength`.